In "Production-Grade Agents on Claude Sonnet 5: Live with Zed and ClickHouse", an on-demand Anthropic webinar, the Zed and ClickHouse teams each explain how they use Claude Sonnet 5 for sustained, high-volume agent work. They cover what the model unlocked for them, the design decisions that made it hold up in production, and where it changed what they could ship. Both teams also reflect on what worked and what didn't.